Reviewing a pull request for a farm-equipment dealer's coding agent, a senior engineer asks where the slow test tool gets declared as a background job. The definition looks like any other custom tool, and she suspects that a setting was forgotten.

Nothing is missing if the code follows Anthropic's Python example for async tools on the Claude Messages API. There, `run_tests` has a `name`, an `input_schema` and the description "Run the test suite of one package. A run takes minutes." That description is the only hint of slowness in the definition. The background behavior lives in the application's loop, which submits the work to a thread pool and answers the call at once:

```python
running[tool_use_id] = executor.submit(run_tests, package)
return {
    "type": "tool_result",
    "tool_use_id": tool_use_id,
    "content": f"Started the tests of {package}. They are still running.",
    "status": "running",
}
```

So the lines to review are the `executor.submit` call and `"status": "running"`. Async tools also require a model that supports them.